**Q: My type check rejected a streamed tool input in my manual Python loop. What do I send back to Claude, if anything?**

Skip the tool and answer that call with an error `tool_result`. Match it using `block.id`, set `is_error` to `True`, and put the rejected arguments under an `INVALID_JSON` key. This example checks a `write_file` tool that uses eager input streaming on the Claude API:

```python
import json

tool_results = []
for block in tool_uses:
    args = block.input
    if not (isinstance(args, dict) and isinstance(args.get("path"), str)
            and isinstance(args.get("contents"), str)):
        tool_results.append({
            "type": "tool_result", "tool_use_id": block.id, "is_error": True,
            "content": json.dumps({"INVALID_JSON": json.dumps(args)}),
        })
        continue
    # valid input proceeds from here
```

`tool_uses` lists the response's `tool_use` blocks. `json.dumps` is applied twice: first to `args`, then to the wrapping object.